Some endpoints can't ask for a login, and where they listen matters when a host is reachable through a Claude Enterprise MCP tunnel. Move a health check, a metrics endpoint, or a sign-in-free MCP server to a port the tunnel has no route for. Endpoints for OAuth registration, tokens, or metadata are allowed to remain open where they are. All other paths on that port need authentication, because what opens the whole internal host and port, path by path, is the tunnel's route.